Marcus administers Claude Tag for a software company. He has been uploading instruction sets for Claude one by one in the console, and he wonders whether moving them to GitHub is worth an afternoon.

Uploading individual skills in the console works, and no repository is required. A skill here means instructions that teach Claude a specific tool or process. A skills repository repays the setup in three ways. Claude can propose changes to it. Every change goes through version control and code review. And Marcus can attach the same skills to multiple bundles, the collections of repositories and plugins managed under Claude's access, without uploading them again.